**To switch translation off in Zoom live transcription on Windows, I pass 0 as the target language, don't I?**

No. The value that disables translation is -1, while 0 is the language ID for English. In the Zoom Meeting SDK for Windows, `IClosedCaptionController::SetTranslationLanguage(int)` sets the language that live transcription is translated into. Passing 1 selects Chinese, which is what the captions example in the Zoom plugin (from Anthropic's `knowledge-work-plugins` repository) uses. The method returns an `SDKError` that the example compares with `SDKERR_SUCCESS`. The variable `g_captionController` below is the `IClosedCaptionController*`; replace `1` with `-1` to turn translation off.

```cpp
// Set translation language (1 = Chinese, -1 = disable translation)
SDKError err = g_captionController->SetTranslationLanguage(1);
if (err != SDKERR_SUCCESS) {
    std::cerr << "Failed to set translation language: " << err << std::endl;
}
```